**Beyond scanning content, can Inference hooks enforce things like "only during working hours" or tell us how staff use Claude?**

Both are recognized uses. In a Claude Enterprise organization, Inference hooks send governed prompts to your AI security server, which returns allow or deny before inference runs.

As a policy engine, the server applies your organization's own rules at that point. Model allowlists, project-scoped restrictions and working-hours controls are all examples of such rules.

As prompt telemetry, the same traffic lets you measure how your organization uses Claude at the moment of use. The logic lives in the server that you or your security vendor operates.